**I typed /btw in the Claude Code panel in VS Code and expected the little overlay I get in the terminal. Where do follow-ups go?**

The VS Code extension handles this differently. `/btw` is Claude Code's command for a side question, meaning a question about your current work that doesn't get added to the conversation history. In the terminal, the answer shows up in a dismissible overlay with no follow-up turns. In the VS Code extension's chat panel, `/btw` opens a side question panel instead, and that panel is where you type your follow-up questions.

Check your version if this isn't what you see: the side question panel needs the Claude Code VS Code extension at v2.1.227 or later.